Jonas administers developer tooling for a company. He wants files that engineers mention in prompts to be opened by Claude's own tools, rather than inserted straight into the conversation. He put a setting in a repository's project settings, and nothing changed.

The Claude Code variable for this is `CLAUDE_CODE_DISABLE_FILE_MENTIONS`. Set to `1`, it stops `@` references from including file contents and directory listings. Claude receives the referenced paths instead, with a note to read them using its file tools.

```text
CLAUDE_CODE_DISABLE_FILE_MENTIONS=1
```

Location matters. The variable belongs in the shell, or in the `env` block of user settings or managed settings. Claude Code ignores it in project and local settings, which explains Jonas's result. It also requires Claude Code v2.1.299 or later.